Mixing up two issuer URLs is one way to break Claude API access for a pod whose identity comes from Idira Secure Workload Access (SWA). The federation rule's issuer needs the SWA issuer URL, and entering the Kubernetes cluster's URL there can make the Workload Identity Federation exchange fail. A correct URL shifts suspicion to key rotation and caching as the next area to examine. On the Authentication events tab of the Claude Console, the reason tied to these checks is `jwt_kid_not_in_jwks`.